In-app sign-in, through which Claude Code signs developers in to their organization's cloud provider with Google, Workforce Identity or Entra ID, doesn't extend to the commands, hooks and MCP servers that Claude Code runs. None of them use the in-app sign-in that the admin configured in the Enterprise Admin Console. For Google Cloud, they use the developer's own Google Cloud credentials, if the developer has any.